To see what people ask a trivia-night question generator, its developer has been printing prompts to the console, where they vanish at every redeploy. She wants a lasting record of what went to Claude and what came back.

Her app uses Claude Models on Google Cloud (Google managed), which Google operates as part of Agent Platform, so the tool for this is Agent Platform's request-response logging service. It logs prompts and completions. Switching it on gives neither Google nor Anthropic any access to the content. As for how much to retain, Anthropic recommends keeping at least the most recent 30 days of logs, since they help you understand your activity and investigate possible misuse. Logging is distinct from data sharing, the separate setting for Claude Opus 5.6 that does give Anthropic access to prompts and responses.